The eval-audit-and-sweep skill, from Anthropic's Picking the Right Model workshop, gives Claude one rule for shortening the tau2-bench sweep's cell list, which is the set of model, thinking and effort combinations to run. A model may be dropped only if the user lacks API access to it. The list covers `claude-haiku-4-5`, `claude-sonnet-4-6` and `claude-opus-4-7`, and Claude is told not to trim it for cost or time.